# Two ways to add the Linear MCP server to Claude Code

Kashyap Coimbatore Murali's Claude Code ROI guide, in the anthropics/claude-code-monitoring-guide repository, uses data from the project management tool Linear in its productivity reports. To reach that data it adds a Linear server to Claude Code through MCP (Model Context Protocol), for which Claude Code has built-in support. The guide shows a command-line route and a configuration-file route.

**Through the CLI.** One command adds the server, a second confirms it, and a restart of Claude Code then activates the integration:

```bash
claude mcp add linear -s user -- npx -y mcp-remote https://mcp.linear.app/sse
claude mcp list
```

**Through `.claude.json`.** The alternative is to write the entry directly into the file, under the `mcpServers` key:

```json
{
  "mcpServers": {
    "linear": {
      "type": "stdio", 
      "command": "npx",
      "args": ["-y", "mcp-remote", "https://mcp.linear.app/sse"]
    }
  }
}
```

| Point | CLI | `.claude.json` |
|---|---|---|
| Server name | `linear`, after `claude mcp add` | the key `"linear"` |
| Program launched | `npx`, after the `--` | `"command": "npx"` |
| Arguments | `-y mcp-remote https://mcp.linear.app/sse` | the same three values in `"args"` |
| Extra setting shown | `-s user` | `"type": "stdio"` |

Both versions launch the same program with the same arguments and point at the same Linear URL. They differ in one visible setting each: the command carries the `-s user` flag, while the JSON entry states the type `stdio`. The guide presents the CLI first and lists its follow-up steps there, namely running `claude mcp list` to see that the server is working and restarting Claude Code afterward. It offers the JSON entry for those who configure the server in the file instead.